The first `ant apply` in a project belongs on your own machine, not in GitHub Actions. It writes `claude-lock.json`, the lockfile that tracks the Claude API resources created from your files, and you commit that file before turning the apply workflow on. The order matters because the workflow's last step commits changes only to a lockfile that Git already tracks.